**Claude Code returns `Unknown command: /web-setup`. Was the command removed?**

*I'm inside the CLI, authenticated with my API key as always. The menu shows `No commands match "/web-setup"`.*

The command exists but is hidden for you. Either of those messages, or a reply that it's unavailable, means Claude Code is hiding `/web-setup`, and the usual cause is authentication with an API key or a third-party provider.

To fix it:

1. Remove any credential that takes priority over a `/login` sign-in.
2. Restart Claude Code.
3. Run `/login` and sign in with your claude.ai account.

Organization settings can hide it too: Quick setup being off on Team and Enterprise plans, the `allow_remote_sessions` policy being off, or an Enterprise organization with Zero Data Retention or the HIPAA configuration.